Claude Team and Enterprise plans store data in the United States. Processing is a separate matter from storage: by default it may route through data centers in the US, Europe, Asia and Australia. Enterprise plans on usage-based billing have the option to restrict inference to the US.